A command-line tool translates subtitle files by sending each one to Claude asynchronously. After submitting the last file it closes the client, and some runs end with `RejectedExecutionException` and missing translations.

The order of those steps is the problem. With the Anthropic Java SDK, an async call can fail with `RejectedExecutionException` if the client is closed before the call finishes. An async call returns a `CompletableFuture` while its work may still be pending, so reaching the end of the submit loop doesn't mean the translations are done.

The tool should keep every future and wait on it, using standard Java methods such as `join()`:

```java
CompletableFuture<Message> first = client.async().messages().create(firstParams);
CompletableFuture<Message> second = client.async().messages().create(secondParams);

CompletableFuture.allOf(first, second).join();
// close the client after this point
```

Both parameter values are `MessageCreateParams` objects, one per subtitle file.